**Who changed an Anthropic federation rule, and whether it still works**

An archived Anthropic federation rule refuses token exchange for the external OIDC identity it binds. Terraform users can see that state, along with the rule's history, through the `anthropic_federation_rule` data source. The actors who created, last updated and archived the rule appear as tagged IDs prefixed `user_` or `svac_` in `created_by_actor_id`, `updated_by_actor_id` and `archived_by_actor_id`. Creation and last-update times are in `created_at` and `updated_at`. The attribute that marks the rule as archived when set is `archived_at`.